**Custom conversation retention period and local sessions**

The custom conversation retention period is set on the Data and privacy page under Organization settings in claude.ai. When the Claude Enterprise organization that ran a local session (a session on a user's machine) has set a finite period, it replaces the Compliance API default of 6 years from capture, whether it is shorter or longer. Only a period for chats or for all data has this effect; periods for projects or artifacts leave local sessions untouched. Organizations with HIPAA readiness enabled do not get the 6-year default.